**Telling Apart the Parts of the Functionize MCP Plugin**

The word Functionize appears in the name of every part of the Functionize MCP plugin, so the parts are easy to confuse. The comparison below separates them as the plugin's Claude marketplace listing on claude.com presents them.

| Name | What it is | What the listing says about it |
|---|---|---|
| Functionize MCP | The plugin as a whole | It connects Claude to the hosted Functionize MCP server and bundles skills for driving it well. |
| Functionize | The connector | It connects to mcp.functionize.com. |
| `functionize` | A skill | It is for operating and referencing the Functionize Agentic Studio test platform and its conversational agent session. |
| `functionize-prompting` | A skill | It is the second of the two skills included. |

Capitalization distinguishes the two most similar names. Functionize with a capital letter is the connector, the piece that reaches the server. The lowercase `functionize` is a skill, and its description says to activate it whenever a user mentions Functionize or the Functionize agent session.

The connector and the skills match the two halves of the plugin's description. Connecting Claude to the hosted server is the job of the connector, which goes to mcp.functionize.com. Driving that server well is the purpose given for the skills, whose stated coverage is test authoring, session management, and agent-orchestration workflows. The listing gives those three areas for the bundled skills as a group.